**Two statements to reach Claude's US regional endpoint from PHP**

Sending a user message to Claude Opus 4.6 over Bedrock's US regional route takes a PHP request with three named arguments, `maxTokens`, `messages` and `model`, plus a client to call it on:

```php
$client = Anthropic\Bedrock\Client::fromEnvironment();

$message = $client->messages->create(maxTokens: 256, messages: [['role' => 'user', 'content' => 'Hello, world']], model: 'us.anthropic.claude-opus-4-6-v1');
```

This model does not take API version `2026-10-21` on `bedrock-runtime`, so a project calling it keeps its current Anthropic SDK version pinned. The client comes from `fromEnvironment()` on `Anthropic\Bedrock\Client`.